**Using a reference `SessionStore` adapter with `query()`**

The Claude Agent SDK's TypeScript reference `SessionStore` adapters for S3, Redis and Postgres are copied, not installed. Copy the adapter's directory into your project (the adapter itself is `src/{Backend}SessionStore.ts`), install the backend client, and pass the store through `query({ options: { sessionStore } })`. They sit under `examples/` so that the SDK package carries no heavyweight optional dependencies, and they are reference code, not maintained for production.

```typescript
import Redis from 'ioredis'
import { query } from '@anthropic-ai/claude-agent-sdk'
import { RedisSessionStore } from './RedisSessionStore.js'

const store = new RedisSessionStore({
  client: new Redis({ host: 'localhost', port: 6379 }),
  prefix: 'transcripts',
})

for await (const message of query({
  prompt: 'Hello!',
  options: { sessionStore: store },
})) {
  if (message.type === 'result' && message.subtype === 'success') {
    console.log(message.result)
  }
}
```